In the Anthropic Terraform provider, the provider block's `workspace_id` argument has a particular job on Claude Platform on AWS and on Claude Models on Google Cloud (Anthropic managed). On those two platforms, it names the workspace that the provider acts in, and it is set in place of `organization_id`. The named workspace has to exist already when you run `terraform plan`. The argument doesn't limit access: what your cloud credentials can reach is determined by your cloud's IAM.